# Compaction on demand in a TypeScript tool runner

Compaction replaces a stretch of conversation with a summary of it. Under the `compact-2026-09-04` beta of the Claude API, the developer picks the moment. A request that carries the `compaction` param gets back one `compaction` block and no reply, and that block takes the place of the messages it summarizes.

The tool runner in the Anthropic TypeScript SDK, the loop that calls Claude and executes the tools it requests, performs this exchange when you call `runner.compactBeforeNextTurn()`. You have to list the beta yourself, because the runner does not add it. A token threshold is a typical trigger:

```ts
const runner = anthropic.beta.messages.toolRunner({
  model: 'claude-sonnet-5-6',
  max_tokens: 1000,
  betas: ['compact-2026-09-04'],
  messages: [{ role: 'user', content: 'Find every page that mentions rate limits.' }],
  tools: [searchDocsTool], // a runnable tool, e.g. made with betaZodTool
});

for await (const message of runner) {
  if (message.usage.input_tokens > 100_000) {
    runner.compactBeforeNextTurn();
  }
}
```

Nothing is summarized at the instant of the call, which merely schedules the work. The current turn completes first, tool calls included, and a turn paused with `pause_turn` is resumed and finished. The runner then asks for a summary, swaps its history for the compaction response, and continues. A call made before iteration starts turns the compaction into the first request, unless a paused turn must be finished ahead of it.

Your loop receives the compaction response as an ordinary message. You can recognize it by `stop_reason: 'compaction'`, and you read the summary from the `content` of its first content block. Its top-level `usage.input_tokens` and `usage.output_tokens` are both 0, and the cost appears in `usage.iterations`. This message is not counted against `max_iterations`.